**Q: What kinds of systems is the code map option in Anthropic's Playground plugin meant for? I'd like some ideas before trying it.**

A playground is a self-contained HTML file with interactive controls, a live preview and a prompt that you copy back into Claude. A code map is the kind that visualizes architecture and lets you click components to comment on them. The plugin's code-map template lists seven example topics:

1. Codebase architecture explorer
2. Microservices map
3. React component tree
4. API architecture
5. Agent system
6. Data pipeline
7. Plugin/extension architecture

The template lives at `plugins/playground/skills/playground/templates/code-map.md` in the GitHub repository anthropics/claude-plugins-official.